**A polyglot codebase that wants traced Claude calls**

One organization's web front end is PHP, its data jobs are Python and its gateway is Rust, and each calls Claude. All three can be traced, because the Anthropic SDK's OpenTelemetry setup exists for those languages along with TypeScript, C#, Go, Java and Ruby. Each team starts by getting the latest Anthropic SDK for its language, either as a fresh install or as an upgrade.